Every additional turn in a Claude Messages API conversation makes `messages` two entries longer. The first new entry replays what Claude just returned, and the second carries what the user says next. Replaying means copying all of the blocks without edits, so extracting the text and discarding the rest isn't enough during tool use, when `thinking` blocks and `tool_use` blocks have to go back as they came. In API terms, the first entry is an `assistant` message holding the previous response's `content` array, and the second is a `user` message.